**Q: My understanding is that in the Small Business plugin's boutique example, the owner signs off on the content brief before any posts get generated. Do I have that right?**

Yes. In the retail boutique example for the content-strategy skill in Anthropic's Small Business plugin, the finished brief, which is the plan for what the sample vintage clothing shop should promote, goes first to the owner for approval with the prompt "Does this feel right? Anything to adjust?" Once the owner approves, the brief is passed to another skill, `social-content-engine`, to generate social posts, emails and graphics for the next 30 days. The example lists both steps, approval and then handoff, under "Next steps".